A proxy or gateway between an application and the Claude API takes the P-384 fix on its outgoing connections: turn on TLS 1.3 or the P-384 curve (`secp384r1`) there, without disabling the versions and curves already in use. Whether that fix is needed can be learned from a test request made with the client, proxy, and TLS settings normally used for Claude. A failed handshake means it is needed. The address for this test, suitable because it uses P-384, is `https://code.claude.com/docs`.